Kwame's field-service agent hit two snags in one afternoon. A tool call failed with an error saying the method was not found, though the stored tool list still had minutes left. Later, the server went down just as an expired list needed refreshing, and the agent stopped working.

The Model Context Protocol (MCP) specification, version 2026-07-28, gives clients room in both situations. A client may re-fetch before the `ttlMs` time-to-live expires if it has reason to believe the data has changed, such as an unexpected tool-call error saying the method was not found or the parameters were invalid. A client may also serve a stale response when errors occur during re-fetching, such as network issues or server downtime. Kwame makes his client call `tools/list` again after such an error and fall back to the expired copy when a refresh fails.